**What skills do I actually come away with from "AI Fluency for Scientists (beta)" on Claude Academy?**

The course sets out three abilities you should have by the end. First, you can get help analyzing sensitive data without sharing the data itself. Second, you can ask for answers you are able to check, meaning answers that show the code, the assumptions and the sources behind them. Third, you can hand off a whole workflow to an AI and then test whether the result deserves your trust. These skills are taught over 40 lessons lasting about 3 hours, and most lessons are hands-on exercises in Claude. The course is aimed at working life scientists.